**`agent.custom_tool_use` and its Messages API counterpart**

`agent.custom_tool_use` is the event through which Managed Agents delivers a call to a custom tool. Such a tool is declared on the agent, with its `type` set to `"custom"`. The Messages API arranges things differently. There the definition travels inside the request, in the top-level `tools` parameter, and your application returns the tool's output as `tool_result` blocks. Usage depends on which of the two Claude Platform products you build on.